`GET /v1/agents` lists agents in Claude Managed Agents, a beta feature of Claude Platform. An agent is the resource that holds fields such as `model`, `system` and `tools`. The raw HTTP request needs no body and uses the common Managed Agents headers, including `anthropic-beta: managed-agents-2026-04-01`.

```bash
curl https://api.anthropic.com/v1/agents \
  -H "Content-Type: application/json" \
  -H "x-api-key: $ANTHROPIC_API_KEY" \
  -H "anthropic-version: 2026-10-21" \
  -H "anthropic-beta: managed-agents-2026-04-01"
```